Tomás runs internal tooling at a design studio. The studio owns a plugin, and he wants to decide how it applies to one team now and perhaps to everyone later. He is wondering whether that takes one kind of request or several.

One Claude API endpoint covers it: Set Plugin Installation Setting. An installation setting says which members an organization-owned Plugin is for, and this endpoint either sets it or changes it. The method is `POST`, and the path carries the Plugin's identifier and a target:

```
POST /v1/organizations/plugins/{plugin_id}/installation_settings/{target}
```

The setting applies to the whole organization or to one RBAC Group. Tomás can therefore write a setting for the team's RBAC Group today, revise it later through the same endpoint, and use that endpoint again when he wants an organization-wide setting.